**Q: I figured I'd switch on compaction for all my Claude API agents, just to be safe. Most of their sessions are pretty short and never come near the context limit. Any downside?**

Yes. Compaction replaces earlier conversation with a summary, and it is lossy: specific details get summarized away. That trade makes sense when a conversation gets long and the agent needs headroom to continue. If your sessions stay well under the context window, you would be giving up fidelity for headroom you don't need, so skip compaction for those agents.

Every added primitive also brings more settings to tune and more interactions to trace. Before enabling compaction on a given agent, check whether its sessions really grow long enough to need it.